Customer experience with a Claude support chatbot can be gauged by asking customers and by analyzing their conversations. Asking usually means a survey after the interaction, where a result of at least 4 out of 5 is the goal; this is the customer satisfaction score, or CSAT. Analyzing means running sentiment analysis tools on the start and the finish of every conversation. In 90 percent of interactions the closing sentiment should equal or exceed the opening one, a benchmark named sentiment maintenance.